Can any other tool in the environment open the downloaded file? The answer decides one field when an application finishes a download for the Claude API's browser use tool (`browser_toolset_20260801`). If the bash tool or `file_upload` can read the saved location, send that location. If no tool in the same environment can reach it, omit the location, and the application-assigned `download_id` remains the sole way to identify the download. The field in question is `path`, on the `download_completed` entry inside the `state_changes` list of a `browser_state` block.